**Essays and code, or only their own bookings**

A customer of one product can have Claude write an essay, generate code or produce a video of any scene. A customer of another product gets answers about their own bookings, or listings from the company's catalog, and nothing beyond what the product allows. The first has open-ended output, and the second has limited output as long as the product enforces that restriction. This contrast is the second of the two questions that Claude Platform uses to classify an offering as promptable or non-promptable, following the question about instructions.